Hiro, a DevOps engineer, has been handed a Zoom meeting bot that runs on a colleague's workstation and must now run in a container. He needs to know which operating system image to start from and which system packages to add.

The Dockerfile in the Zoom plugin's Linux transcription bot guide (partner-built/zoom-plugin in anthropics/knowledge-work-plugins) starts from `ubuntu:22.04`. It installs the build tools `build-essential` and `cmake`, eight X11/XCB libraries, the development packages `libglib2.0-dev` and `libcurl4-openssl-dev`, and the audio packages `pulseaudio` and `pulseaudio-utils`.

```dockerfile
FROM ubuntu:22.04

# Install dependencies
RUN apt-get update && apt-get install -y \
    build-essential cmake \
    libx11-xcb1 libxcb-xfixes0 libxcb-shape0 libxcb-shm0 \
    libxcb-randr0 libxcb-image0 libxcb-keysyms1 libxcb-xtest0 \
    libglib2.0-dev libcurl4-openssl-dev \
    pulseaudio pulseaudio-utils
```

The PulseAudio packages are there for headless audio: the same guide starts PulseAudio in the container and creates virtual audio devices before the bot runs.